A tutoring agency's coordinator has lost track of which phone lines the agency owns, and she needs one more line for a new Vancouver branch while freeing up an old one.

AgentPhone's phone-number capability handles this from Claude. It lets an agent buy, list, attach and manage numbers, and the numbers it offers are US and Canada numbers, which covers Vancouver. Four of the connector's listed tools belong to this job:

```
buy_number
list_numbers
attach_number
detach_number
```

She could start with `list_numbers` to see what the agency has, use `buy_number` for the new branch, put it to use with `attach_number`, and free the old line with `detach_number`.